An ID such as `marketplace_01HxQ3v9KpZ2mTn8RwLc4Ys7`, recognizable by its `marketplace_` prefix, identifies a plugin marketplace in the Plugins API, which the Claude API offers to Claude Enterprise organizations only. To tell the Update Plugin Marketplace endpoint which marketplace to update, a caller puts this string at the end of the URL path:

```
POST /v1/organizations/plugin_marketplaces/marketplace_01HxQ3v9KpZ2mTn8RwLc4Ys7
```

The path parameter that the ID fills is named `marketplace_id`.